**Static members of the `ZoomVideo` module**

`ZoomVideo`, the global module of the Zoom Video SDK for Web, carries static members that are used before a session. The Zoom plugin's "Singleton Hierarchy: Navigation Guide" lists eight methods and one string. `createClient()` returns the singleton `VideoClient`, the root object for session work. A trailing `?` in a signature marks an optional argument.

```
createClient()               → VideoClient (singleton)
destroyClient()              → Promise<void>
checkSystemRequirements()    → MediaCompatibility
checkFeatureRequirements()   → SupportFeatures
getDevices(skip?)            → Promise<MediaDeviceInfo[]>
preloadDependentAssets(path) → void
createLocalVideoTrack(id?)   → LocalVideoTrack
createLocalAudioTrack(id?)   → LocalAudioTrack
VERSION                      → string
```